Whether a connector that feeds Vanguard model portfolio data into Claude counts as investment advice is addressed by a notice on its marketplace page. The notice says that third-party tools do not constitute investment advice and are offered for informational purposes only. Readers find this warning on the Claude marketplace listing for Vanguard Advisor Tools.